**`admin.group_limit_mode` (Claude apps gateway)**

`group_limit_mode` decides which spend cap applies to a developer who is in several groups that have caps. It is an optional field in the `admin` block of a Claude apps gateway's `gateway.yaml` and accepts two values: `min`, the default, enforces the most restrictive cap, and `max` enforces the least restrictive. Spend enforcement and the `/effective` endpoint both use the setting.

```yaml
admin:
  group_limit_mode: min
```